A self-hosted sandbox worker on Claude Models on Google Cloud (Anthropic managed) authenticates with Google Cloud credentials. It does not use an environment key. Sessions that run through such a worker also have a limit: they can't use memory stores. Both points belong to the self-hosted sandboxes beta on this platform, where the developer writes the worker against the Environments Work endpoints.